The telemetry side of a drone-survey product is written in Go and its report builder in Java. Both call Claude through Google's Agent Platform today, and the lead developer wants a find-and-replace list before switching to the version that Anthropic runs.

The current setup is Claude Models on Google Cloud (Google managed). The target is Claude Models on Google Cloud (Anthropic managed). Both use the Anthropic SDK, with these entry points:

| SDK | Google managed (now) | Anthropic managed (target) |
| --- | --- | --- |
| Go | `vertex.WithGoogleAuth()` | `googlecloud.NewClient()` |
| Java | `VertexBackend` | `GoogleCloudBackend` |

In Go the names are lowercase, and the function differs as well as the prefix: `WithGoogleAuth()` belongs with `vertex`, and `NewClient()` belongs with `googlecloud`. In Java only the first part of the name changes in front of `Backend`. Renaming is only part of the move, because access to each offering is granted through its own IAM roles.